Once per project, two services have to be switched on before that project calls Claude Models on Google Cloud (Anthropic managed). Three routes do the job. You can use the Claude page in the Google Cloud console, you can use **APIs & Services**, or you can work from the command line. The command-line route passes both service names and your own project ID, in place of `my-project-id`, to `gcloud services enable`:

```bash
gcloud services enable claude.googleapis.com \
  anthropic-managed-claude.cloudpartnerservices.goog \
  --project=my-project-id
```